An executive assistant has a calendar reminder that says "run the inbox roundup," and on busy mornings she ignores it. She would prefer the list to be waiting before she opens Slack. Claude Cowork handles this with a scheduled task. She has already saved her routine as a skill called /message-sweep, which groups unread messages by topic and drafts replies. She can open Scheduled in the sidebar or ask Claude directly:

```
Set up a scheduled task: run /message-sweep every weekday at 8:00am against Slack, Teams, and Gmail, and post the topic-grouped sweep with drafts to me as a Slack DM.
```

The task then runs every weekday at 8:00am against her live connectors and delivers the list with reply drafts as a Slack DM.